An endpoint-protection company on Claude Platform on AWS runs services in several languages. A Go engineer can't find any method for generating a customer's Verification Portal link among the SDK's regular user profile calls.

On Claude Platform on AWS, the call that creates an enrollment link for a user profile (`POST /v1/user_profiles/{id}/enrollment_url`) is in the beta namespace of the Anthropic SDKs and CLI:

- Go: `client.Beta.UserProfiles.NewEnrollmentURL()`
- Python: `client.beta.user_profiles.create_enrollment_url()`
- TypeScript: `client.beta.userProfiles.createEnrollmentURL()`
- C#: `client.Beta.UserProfiles.CreateEnrollmentUrl()`
- Java: `client.beta().userProfiles().createEnrollmentUrl()`
- PHP: `$client->beta->userProfiles->createEnrollmentURL()`
- Rust: `client.beta().user_profiles().create_enrollment_url()`
- CLI: `ant beta:user-profiles create-enrollment-url`

Capitalization differs between languages: Go, TypeScript and PHP end in `URL`, while C# and Java end in `Url`. Go is also the one that begins with `New`. The response holds `url` and `expires_at`.